Someone who has already authored a custom skill for upload has no second format to learn when keeping skills in a GitHub repository instead. Claude Managed Agents expects an identical format in both cases. What changes is the delivery: an uploaded skill is attached by ID in the agent's `skills` array, whereas a repository skill is discovered under the root `.claude/skills` directory when a cloud sandbox session starts. The file whose format carries over unchanged is `SKILL.md`.